**Keeping reply settings on a runner that compacts (Anthropic TypeScript SDK)**

A beta tool runner configured with `stop_sequences`, a forced `tool_choice` (`any` or `tool`), `output_config.format` (or the deprecated `output_format`), a `fallbacks` entry with its own `output_config.format`, or `context_management` doesn't need those removed by hand before `compactBeforeNextTurn()`. The runner drops them for the summary request and sends them again afterwards. The API does not accept them together with `compaction` (beta `compact-2026-09-04`), since such a request returns just the compaction block. One exception: a `compact_*` edit in `context_management` makes `compactBeforeNextTurn()` throw.